Who deals with an absent or unreadable file when a script in an Agent Skill tries to open it? With a Python function body of only `return open(path).read()`, the script just fails and Claude inherits the problem. The script should take responsibility itself. Catching `FileNotFoundError`, it can report the missing file, create it with default content and return `""`. Catching `PermissionError`, it can report that access failed and supply a default. Skill authors know this principle as "solve, don't defer."